# Pre-Release Checklist: A Streaming Claude Assistant in TypeScript

An assistant built on the Claude API's TypeScript SDK has a command-line front end, a web front end and a set of tools. Four items deserve a check before it ships.

**1. Terminal output appears as it is generated.** Text deltas, the small pieces of text that the stream delivers, should be written with `process.stdout.write()`. This keeps the output flushed and displays it immediately.

**2. Token usage is recorded.** Among the stream events, `message_delta` is the one to read for usage information. The loop below satisfies this item and the previous one.

```typescript
const stream = client.messages.stream({
  model: "claude-opus-5-6",
  max_tokens: 64000,
  messages: [{ role: "user", content: "Draft a packing list" }],
});

for await (const event of stream) {
  if (
    event.type === "content_block_delta" &&
    event.delta.type === "text_delta"
  ) {
    process.stdout.write(event.delta.text);
  } else if (event.type === "message_delta") {
    console.log(`\nOutput tokens: ${event.usage.output_tokens}`);
  }
}
```

**3. The web page does not redraw for every token.** What suits a terminal can be wasteful in a browser. `content_block_delta` fires for each token or chunk, so consider holding back a few tokens and rendering them together, which avoids excessive DOM updates.

**4. Tool-using turns are assembled from the right parts.** An agentic loop is one in which Claude requests tools and the program runs them over several turns. To stream such a loop by hand (the streaming manual loop), combine `stream()` and `finalMessage()` with a tool-use loop: `stream()` supplies the live output for a turn, and `finalMessage()` supplies the finished message for the loop to work with.